Before a customer meeting, a seller may need the status of each open opportunity, the account team's discussions from that week, threads nobody has answered, and questions left over from earlier calls. On request, Claude draws these from email, Slack, and Salesforce into one brief. People who appear as stakeholders in the threads but are missing from Salesforce get added as account contacts. Anthropic offers this call-prep capability in its Salesforce in Claude plugin.